**Does my session cleanup job also clear risk reviews?**

*We have a nightly script that deletes finished sessions on self-hosted Claude Managed Agents. I'd been counting on it to remove everything connected to them.*

It won't remove the reviews. Risk detection, the feature in which Claude reviews agent sessions for risky behavior, keeps its reviews in your database. A review stays there after you delete the session it was about.

For your script, that means a session can be gone while its review remains. If you keep an inventory of what the server stores, list risk detection reviews as their own item, separate from sessions. The risk detection data handling details cover the subject further.